Ben is comparing sandbox providers and plans to try the Modal demo from anthropics/claude-quickstarts first. He wants to create the agent and its environment, and to know whether he must repeat that for each provider.

The one-time setup runs from `managed-agents/self-hosted-sandboxes/webhook-demo/`:

```sh
ant apply .
```

`ant apply` reads the agent from `agents/webhook-demo.md` and the self-hosted environment from `environments/webhook-demo.yaml`. It shows the plan, creates both once he approves, and records their IDs in `claude-lock.json`. Ben then mints an environment key in the Console under Environments -> the environment -> Keys. The five webhook-started providers share that one directory, so he runs the command once, whichever of them he deploys.